When a social studies lesson is adapted into below, at and above tiers, the teacher receives a plan of no more than 3 pages. It opens with the Learning Objective and the Differentiation Overview, moves through Tier Design, Formative Check, Anchor Activity and Flexible Grouping, and ends with Why this works (1), Why this works (2) and Next Steps. This document, titled "Differentiation Plan: [Lesson Title]" and identified as `id: teacher_plan`, is templated in `references/social_studies.md` within the `k12-lesson-differentiation` skill of Anthropic's k12-teacher-skills repository on GitHub.